A language-tutoring app has its agent write a progress summary as the last step of each lesson. The developer hosts the tool sandbox herself and worries that this final write arrives too late to be saved. She drafts a cleanup script that copies the notes out and deletes the folder.

Claude Managed Agents covers both jobs when the notes are in a memory store. In a self-hosted environment, the SDK worker `EnvironmentWorker` (Python, TypeScript or Go) holds a local copy of each store under `/mnt/memory/` and tears it down when the session ends. It performs a final sync, spends up to 30 seconds flushing pending uploads, and then removes the store directories.

The summary written in the last moments is covered by that teardown, so her script can go. She does need to let the worker finish, since a killed worker performs none of these steps.